Salesforce requests at Canto are picked up in Slack by agents that debate the right solution and then build it, while a human approves every stage. What the agents learn goes back into shared documentation, "so each ticket makes the next one faster," according to CEO Wain Kellum in an interview with Anthropic. There are 15 of these Claude-powered agents, and they are run by Canto's revenue operations team, known as RevOps.